**Reference card: partner drivers and their public code**

Claude works in a browser or on a desktop through the browser and computer toolsets in Anthropic's Python and TypeScript SDKs, both in beta. Each toolset needs a driver, the component that operates the browser or the desktop. Four partners publish drivers of their own.

| Partner | Toolset served | Code on GitHub |
| --- | --- | --- |
| Browser Use | Browser | Quickstart at `examples/integrations/toolsets-for-claude` in `browser-use/browser-use` |
| Browserbase | Browser, through a Stagehand driver | The `browserbase/claude-cua-toolset` repository |
| Daytona | Computer | Guide on Daytona's own site |
| E2B | Browser and computer | Example at `examples/anthropic-computer-use-orangehrm-js` in `e2b-dev/e2b-cookbook` |

**Reading the card by task.** An agent that takes screenshots of a desktop and uses the mouse and keyboard runs on the computer toolset, so its partner candidates are Daytona and E2B. An agent that navigates and reads webpages runs on the browser toolset, where the candidates are Browser Use, Browserbase and E2B. E2B alone appears in both groups. The Browser Use driver and the Browserbase Stagehand driver serve the browser toolset, so they aren't the choice for a desktop agent.

**Using a driver.** Set up the package and driver class as the partner's docs describe, and pass the driver instance itself as an entry in the tool runner's `tools`. The runner never closes the toolset, so close it when you finish.

**Condition that applies to browsers.** A driver may run freely only against a throwaway browser. Any other browser needs two things first. One is a URL policy, since the SDK checks no URL when none is set. The other is a browser profile that isn't signed in to accounts whose data or actions you wouldn't hand to Claude.